A new operations lead at a logistics company notices that the business is on a different Claude plan than the one in last year's handover notes. Nobody still on staff can say when the move happened or which plan came before.

The activity feed of Anthropic's Compliance API answers both questions. It records a `subscription_upgraded` activity when a subscription plan is upgraded, for example from Team to Enterprise. He can filter the feed to that type:

```
GET /v1/compliance/activities?activity_types[]=subscription_upgraded
```

In each result, `old_plan` gives the previous plan type and `new_plan` gives the plan type after the upgrade. Both are optional and nullable strings, so either may be absent or null. A page can hold fewer than `limit` activities while `has_more` is `true`, so he keeps paging until `has_more` is `false`.